**Why Claude knows the subject of an email it can't open**

An email's subject and sender can show up in Claude's search results even though the message carries a blocked Microsoft Purview label. File names appear the same way in searches and listings, attachment names appear in listings, and the names of OneNote notebooks and sections remain visible although OneNote items are blocked once a list is set. Names and headers lie outside the reach of `sensitivityLabels`, the label list on the local Microsoft 365 connector in Claude Desktop.